The installer has finished on Hana's laptop, and the prompt is blinking at her. She is a high-school teacher building a small quiz app in her spare time, and she has just put Anthropic's terminal coding assistant on her machine. What she doesn't know is how to open it, or from where.

Getting started with Claude Code has two steps in the anthropics/claude-code README. The first is installation, which Hana has done. The second is to navigate to the project directory and run a single command:

```bash
claude
```

So Hana moves her terminal into the folder that holds the quiz app and types `claude` there. Claude Code is an agentic coding tool that lives in the terminal and understands a codebase, and it takes natural language commands for routine tasks, explanations of complex code, and git workflows.